**Is the lowest setting good enough for this workload?**

Whether a workload can get by with less thinking on Claude Opus 5.6 is settled by measurement. Run representative tasks at several settings, including `low`, and record three results for each: output quality, tokens used, and cost per task. Numbers gathered on Claude Opus 5.5 can't stand in for this test, since an identical level yields a different amount of thinking on the two models. The setting being varied is `output_config.effort`, the main thinking control in the Claude API request, which is `medium` by default.